**Two scripts, two jobs: setup and request path for an MCP agent (Claude Managed Agents, PHP)**

Splitting an MCP integration into a one-time setup script and a per-request script mirrors how the beta Managed Agents API divides the work. The agent knows which MCP server exists, by name and URL. A vault stores the credentials, and the session brings that vault along. Both listings need PHP SDK 1.0.0+; older versions want `type:` on most `::with()` calls.

The setup script runs once. Its classes (toolsets, permission policy, web tool configs, MCP server) all come from `Anthropic\Beta\Agents`.

```php
$agent = $client->beta->agents->create(
    name: 'GitHub Assistant',
    model: 'claude-opus-5-6',
    mcpServers: [
        BetaManagedAgentsURLMCPServerParams::with(
            name: 'github',
            url: 'https://api.githubcopilot.com/mcp/',
        ),
    ],
    tools: [
        BetaManagedAgentsAgentToolset20260401Params::with(
            defaultConfig: BetaManagedAgentsAgentToolsetDefaultConfigParams::with(
                permissionPolicy: BetaManagedAgentsAutoPolicy::with(),
            ),
            configs: [
                BetaManagedAgentsWebFetchToolConfigParams::with(enabled: false),
                BetaManagedAgentsWebSearchToolConfigParams::with(enabled: false),
            ],
        ),
        BetaManagedAgentsMCPToolsetParams::with(mcpServerName: 'github'),
    ],
);
```

Here `tools` holds the agent toolset and the MCP toolset side by side. The `defaultConfig` makes auto the default permission policy, which means a call can pause for approval, and `configs` disables web fetch and web search individually. No token appears anywhere in this call.

The request script reuses the stored agent and needs a class from a different namespace:

```php
use Anthropic\Beta\Sessions\BetaManagedAgentsAgentParams;

$session = $client->beta->sessions->create(
    agent: BetaManagedAgentsAgentParams::with(id: $agent->id, version: $agent->version),
    environmentID: $environment->id,
    asyncTools: ['type' => 'enabled'],
    vaultIDs: [$vault->id],
);
```

Because `vaultIDs` takes an array, a session whose MCP credentials are spread over several vaults can attach all of them.